**Q: A colleague keeps mentioning "the 4Ds" from an Anthropic course for people who build products. I assumed it was some design-and-deploy checklist. What does it stand for?**

The 4Ds are competencies for working with AI, and neither design nor deploy is among them. The 4D Framework, taught in the Claude Academy course AI Fluency for Builders, consists of Delegation, Description, Discernment and Diligence. These four are interconnected, and the course presents them as the grounding for every productive AI collaboration in a builder's work. Your colleague will have seen them applied to real builder tasks across the whole span of building, starting with framing a customer problem and running through to shipping a product.